**`com.anthropic.core.http.StreamResponse`: declare, stream, consume**

`StreamResponse<RawMessageStreamEvent>` is the result of calling `createStreaming` on a synchronous client in the Anthropic Java SDK. Two usage points apply. The variable is declared as the resource of a try-with-resources statement, and the chunks of the Claude response are consumed through its `stream()` method, for instance with `forEach`. Below, `client` is an `AnthropicClient` and `params` a `MessageCreateParams`.

```java
import com.anthropic.core.http.StreamResponse;
import com.anthropic.models.messages.RawMessageStreamEvent;

try (StreamResponse<RawMessageStreamEvent> streamResponse = client.messages().createStreaming(params)) {
    streamResponse.stream().forEach(chunk -> {
        IO.println(chunk);
    });
    IO.println("No more chunks!");
}
```